**Q: In the sales demo, Claude writes straight into Salesforce after reading the call transcripts, doesn't it?**

A: Not in that demo. On Anthropic's Claude product overview page, the user asks Claude to update next steps, notes, methodology and competition on matching Salesforce opportunities and adds, "Show me the changes before saving." The illustrative run, labeled "Opus High," reads the week's transcripts and notes in Gong, matches five transcripts to three open opportunities, and drafts 11 field updates in Microsoft Word with nothing saved. The page's other sales examples show Claude writing a pre-call brief on Meridian from Salesforce account history and a Slack deal thread, and building a five-slide QBR deck for Northfield from Salesforce seat and usage exports compared against Q1.